**Q: I pass an MCP server through `--mcp-config` with a relative path in `headersHelper`. Is that safe when Claude switches to a worktree partway through?**

Switch to an absolute path. For servers loaded with `--mcp-config`, Claude Code runs the `headersHelper` (the command that generates request headers on each connection) in the session's primary working directory, but only until Claude enters a worktree mid-session. The same rule covers servers from an agent file in your project and servers supplied through the SDK's `mcpServers` option or `setMcpServers()` method.

If your sessions enter worktrees, write the full path in the command:

```json
{
  "mcpServers": {
    "internal-api": {
      "type": "http",
      "url": "https://mcp.internal.example.com",
      "headersHelper": "/opt/bin/get-mcp-auth-headers.sh"
    }
  }
}
```